"Client-executed" describes where the work of the Claude API's bash and text editor tools takes place: in the developer's own code. The cycle has three steps. Claude returns a `tool_use` block describing the action it wants, the application carries out that action locally, and the application replies with a `tool_result` block. Because the API is stateless, it holds no shell session or filesystem from one turn to the next. Keeping those alive between turns is the job of the application.